A regulatory affairs lead at a medical device maker is tired of checking agency feeds by hand. She wants the checking to happen automatically, she wants only the significant items, and she asks where the frequency is controlled.

The Regulatory Legal plugin for Claude includes a scheduled agent named `reg-change-monitor`. It checks regulatory feeds and posts a filtered digest. The filter is the materiality threshold, the bar for what counts as important, which the plugin's `cold-start-interview` skill learns during setup. The agent runs at the cadence set in this file:

```
~/.claude/plugins/config/claude-for-legal/regulatory-legal/CLAUDE.md
```

That file is where she looks to see how often the monitor runs. If the digest carries too much or too little, the plugin's `customize` skill lets her adjust the materiality threshold without repeating the whole interview.